**I'm new to production reporting. Suppose the total parts count for a shift doesn't match what I get by adding up the good parts, the scrapped ones and the reworked ones. What is the Claude for Manufacturing daily report supposed to do with that?**

It is supposed to tell you about the mismatch. One of the sanity checks in the OEE reference of the daily-production-report skill is that total count equals good plus scrap plus rework. When the sum does not match, the reference takes it to mean that two data sources disagree, and the skill tells Claude to report the discrepancy.

Total count matters because it feeds two of the three components of OEE (overall equipment effectiveness). Quality is good count divided by total count, and performance is ideal cycle time × total count, divided by run time.